Employee expenses and contractor invoices each have two tools named for them in Remote's Claude marketplace listing. For invoices from contractors, the names are `list_contractor_invoices` and `get_contractor_invoice`; for what employees expense, they are `list_employee_expenses` and `get_employee_expense_stats`. These four tools are part of Remote MCP, which the listing describes as giving any AI tool a live, secure connection to Remote's employment infrastructure.